Explicit trust boundaries are a requirement for multi-agent systems, according to Anthropic's Zero Trust for AI Agents guide. Agents should verify the identity and authorization of other agents before accepting delegated tasks. Authorization checks belong at each step of a multi-agent workflow, rather than trusting that the initiating agent had appropriate permissions. Where possible, all inter-agent communications should be logged and unusual delegation patterns flagged for review.